A support engineer on call gets a message that an agent seems to be missing a document. He has a terminal, an API key and the session's ID, and he wants a single command that shows what the session holds without writing a script.

A curl request to List Session Resources, the beta Managed Agents endpoint of the Claude API, does the job:

```bash
curl https://api.anthropic.com/v1/sessions/$SESSION_ID/resources \
    -H 'anthropic-version: 2026-10-21' \
    -H 'anthropic-beta: managed-agents-2026-04-01' \
    -H "Authorization: Bearer $ANTHROPIC_API_KEY"
```

Before running it, he sets `SESSION_ID` and `ANTHROPIC_API_KEY` in his shell. The command sends the version `2026-10-21`, the beta value `managed-agents-2026-04-01`, and the API key as a bearer token in the `Authorization` header. The session's resources come back in the `data` array of the JSON reply.